**The testing-strategy skill: purpose, pyramid and priorities**

Anthropic's GitHub repository anthropics/knowledge-work-plugins contains an Engineering plugin, a software engineering plugin designed primarily for Cowork, Anthropic's agentic desktop application, that also works in Claude Code. One of its skills, defined in `engineering/skills/testing-strategy/SKILL.md`, is named `testing-strategy`. It exists to design test strategies and test plans, and it states its goal as "balancing coverage, speed, and maintenance."

The skill organizes tests with a testing pyramid, a three-level model in which the number of tests shrinks from bottom to top. Unit tests form the base, and the skill describes them as many, fast and focused. Integration tests occupy the middle level, where there are some of them and they run at medium speed. End-to-end (E2E) tests sit at the top. They are few and slow, and they give high confidence.

Where the pyramid sets the proportions among kinds of test, a second piece of guidance decides which code deserves testing at all. The skill names five areas of focus: business-critical paths, error handling, edge cases, security boundaries and data integrity. It also names three things to skip: trivial getters/setters, framework code and one-off scripts.

Read together, the two pieces of guidance answer separate questions. A script written for a single use falls on the skip list, so no level of the pyramid is assigned to it, while the code that handles errors is on the focus list and belongs in the strategy.